Organization webhooks deliver one category of event on Claude Platform: events about enforcement actions on the organization's user profiles. An organization uses the feature by registering webhook endpoints, which then receive those events. It sits alongside other administrative tools, such as the Admin API for members, workspaces, invites, and API keys.